**Can't find a "What's New" page for Claude Mythos 5.2. Does one exist?**

Look under the Fable name. Claude Mythos 5.2 is documented together with Claude Fable 5.2 on the page titled "What's New in Claude Fable 5.2":

```
https://platform.claude.com/docs/en/models/fable-5-2/whats-new-fable-5-2.md
```

The title mentions only Fable, but the page covers capabilities, API changes and availability for both models. Take care with version numbers, because Claude Fable 5 and Claude Mythos 5 are covered on a different page, "Introducing Claude Fable 5". For Mythos 5.2, use the URL above, which returns Markdown when fetched with `curl` or a web fetch tool.